Download Plugin Version Archive is the endpoint in the Claude platform's beta organization Plugins API that downloads the `.zip` archive of one Plugin version. The archive comes back exactly as stored. Downloads of Plugins that come from members' personal plugin marketplaces can be recorded on the Compliance API activity feed.

```
GET /v1/organizations/plugins/{plugin_id}/versions/{version}/content
```